Suppose a gateway rewrites the `Content-Type` header on Amazon Bedrock streams, Claude Code keeps failing with its unexpected content-type error, and the gateway fix isn't ready yet. You can silence the check in the meantime, at a cost in speed: because Claude Code doesn't decode a binary body that arrives under a rewritten header, those requests take a slower non-streaming path. The gateway remains misconfigured and still needs repair. The setting that suppresses the check is:

```text
CLAUDE_CODE_DISABLE_BEDROCK_CONTENT_TYPE_GUARD=1
```